**Isn't `wait` run on Anthropic's side, like a server tool?** It has a versioned type, so I assumed the API handles it and my code never sees it.

Your code does see it, and it has to answer. With async tools on the Claude Messages API, the wait tool (`wait_20261101`) arrives like any tool that your application runs, with `stop_reason` `tool_use` and a block such as:

```json
{ "type": "tool_use", "id": "toolu_02", "name": "wait", "input": { "timeout_seconds": 120 } }
```

Once the tool is in `tools`, this block can show up in any response, even with no async call running. Write the tool loop yourself. The SDK's tool runner doesn't support async tools and replies with its unknown-tool error, such as `Error: Tool 'wait' not found`. Claude Opus 4.8 and newer models support the feature.